**Q: Someone on my team said a Meeting SDK bot shows up in the Zoom participant list but an RTMS bot doesn't. True? And do they log in the same way?**

Your teammate is right about visibility, and the two authenticate differently. The Meeting SDK Bot (Linux) guide in the Zoom plugin, a partner-built plugin in anthropics/knowledge-work-plugins, compares the two kinds of bot.

According to that guide, a Meeting SDK bot is a visible participant. It authenticates with a JWT plus an OBF token, where OBF means the bot joins "on behalf of" a user. An RTMS bot is an invisible, read-only service. Its authentication is listed as a REST API trigger plus a webhook, with no JWT and OBF pair.